**`authorization_servers` check for tunneled MCP servers**

`authorization_servers` is a field in an MCP server's `/.well-known/oauth-protected-resource` document. It matters on a Claude Enterprise MCP tunnel when the OAuth authorization server is inside your network or its source-IP allowlist blocks Anthropic, and that server has both a tunnel route and split metadata. The field must then list the hostname of that route, or sign-in can fail. If the hostname is listed, continue with the standard connector steps. Otherwise edit the document.